# The MCP Inspector TUI: an introduction

The MCP Inspector is a tool for exploring Model Context Protocol (MCP) servers, and its TUI is the version that runs inside a terminal. It offers the same interactive exploration of tools, resources and prompts as the Inspector's web client. Three situations call for it: working on a remote host over SSH, working in a locked-down environment, and preferring to stay in the terminal.

The quickest start names a stdio server directly on the command line, which is called an ad-hoc server:

```bash
npx @modelcontextprotocol/inspector --tui node build/index.js
```

Saved servers are chosen differently than in the Inspector's CLI. The CLI picks one entry with `--server <name>`, a flag the TUI does not have. The TUI loads every server in a catalog or config file and presents them in an on-screen list.

Exploration is organized into tabs:

- **Resources** browses and reads resources.
- **Prompts** lists prompts and renders them with arguments.
- **Tools** shows tools and executes them through form-like inputs.
- **Subscriptions** subscribes to and unsubscribes from resources, on servers that support resource subscriptions.
- **Skills** lists a server's skills and verifies their digests and frontmatter, on servers that declare the skills extension.
- **Tasks** lists tasks, fetches their results, cancels them and clears finished ones, on servers that support Tasks.

Much of the text on these tabs comes from the server, so the TUI protects the terminal that displays it. Terminal control characters in server-supplied names, descriptions, results, resources and error messages are escaped and printed as visible text. A server therefore cannot rewrite your terminal.